Claude Tag, the product that puts Claude in an organization's Slack channels, is available on two plans: Team and Enterprise. It runs on Anthropic's first-party service only, so third-party deployments don't have it. None of the individual plans include it either, which rules out Free, Pro, Max, and Ultra.